**Templated URLs, headers and protocol versions for a remote MCP server**

A URL with `{var}` templates in it, a set of needed headers and variables, and a list of supported protocol versions together make up what is called a remote in a description of a Model Context Protocol (MCP) server. One server can be described with a single remote or with several. The JSON document that holds them, along with the server's name and version, is the MCP Server Card (SEP-2127), which lets a client connect before any protocol exchange.